# Deciding whether to set `inferenceModels` for Amazon Bedrock in Claude Desktop on 3P

`inferenceModels` is the model list for Claude Desktop on 3P. With Amazon Bedrock, its entries are inference-profile IDs such as `us.anthropic.claude-sonnet-5`, where `us.` is the profile's prefix. Three questions settle whether you need the list.

**Which credential type do you use?** A bearer token or a credential helper lets you leave the key unset, and the app then discovers the available Claude models from your account. Every other type, including in-app AWS sign-in and a named profile, requires the list.

**Do you want to control which profile prefix is used?** Leaving the list out has two effects:

* The model picker can show each Claude inference profile that the account lists, `global.` profiles included, and a new session can begin on one of those. AWS can process a request to a `global.` profile in any commercial AWS Region.
* A sub-agent that requests a model by a tier alias, such as `opus`, can end up on a different prefix from its session. This happens when the account lists no profile with the session's prefix for that model, so the sub-agent takes another profile for it.

To hold sessions and sub-agents to a single prefix, such as `eu.`, put only IDs with that prefix in `inferenceModels`. Sub-agents then run on a listed ID or on the session's own model.

**Do you reach Claude through an ARN?** The list also accepts application-inference-profile ARNs and provisioned-throughput ARNs. Give each one a `labelOverride`, which replaces the raw ARN in the picker with a readable name.